**AWS calls from my agent fail signature checks, though I triple-checked the secret in the vault. Would enabling body injection fix it?**

No `injection_location` setting helps here. With a Claude Managed Agents (beta) `environment_variable` vault credential, the sandbox only ever contains an opaque placeholder, and the real value is substituted when the request leaves. An AWS SigV4 client doesn't transmit the secret as is. It calculates a signature from the secret locally, inside the sandbox, which means it calculates from the placeholder. The signature is invalid even though the stored secret is correct.

The same applies to any client that derives a request signature from the secret. Environment variable credentials suit clients that send the secret value verbatim, in a header or body location that the credential has enabled.